Claude Docs works wherever you talk to Claude. On web and desktop, you ask in any conversation or start from the Artifacts tab. In the Claude app for iOS and Android, you can request a doc, open it from the Artifacts tab to view it full screen, and edit it. In Claude Code, you can ask Claude to turn the current session into a spec, runbook, or readout. The doc opens in the side panel on desktop, while in the terminal Claude gives you a link to open it on the web.